Connecting a bucket for Enterprise Frontier Safeguards (beta) in the Claude Console depends on what your signed-in IAM principal may do on Claude Platform on AWS. There are two routes to the storage setup permission. You can write a policy that allows the required `aws-external-anthropic` actions on `Resource: "*"`, including any that the "IAM actions for Claude Platform on AWS" page leaves out. Or you can use the policy that comes with the permission included, `AnthropicFullAccess`.